Local directories and layered instructions both change form when an agent moves from the Claude Agent SDK to Claude Managed Agents (beta). Paths once given through `cwd` and `add_dirs` (TypeScript: `additionalDirectories`) turn into files that are uploaded or mounted as session resources. Instructions once split between `system_prompt` (TypeScript: `systemPrompt`) and a hierarchy of `CLAUDE.md` files collapse into a single string on the agent. That field is `system`, written `system_` in Ruby and `System` in Go and C#.